`claude-agent-sdk`, required at `>=0.1.6` in the archived riv2025-long-horizon-coding-agent-demo repository, is singled out in that repository's ONBOARDING.md guide as the dependency whose version is most likely to cause breaking changes. The guide's reason is that the SDK is "still early-stage software". It advises developers to look for breaking API changes before moving to a newer version.